**Absolute scales are the harder task for a judge**

Placing a lone output on an absolute scale is something model judges do less well than choosing the better of two outputs. That weakness matters when a team compares two versions of a Claude app by grading each version's output on its own and taking the difference. If the quality criteria are fuzzy, showing the judge both outputs together and asking for a preference tends to give the more accurate result. That side-by-side method is pairwise comparison.